**How to request JSON outputs from the Claude Messages API with cURL**

JSON outputs, one of the two structured outputs features, make Claude answer in JSON that follows your schema. In a raw HTTP call, you place the schema in `output_config.format` and set `type` to `"json_schema"`.

1. Pick a credential. The request below uses the access token from a sign-in to the `ant` CLI, printed by `ant auth print-credentials --access-token`. A workload such as a CI job uses a token from Workload Identity Federation instead. If you hold a Developer API key, you can send it in place of the token.
2. Add the `content-type` and `anthropic-version` headers.
3. Describe the fields you want and post the body.

```bash
curl https://api.anthropic.com/v1/messages \
  -H "content-type: application/json" \
  -H "Authorization: Bearer $(ant auth print-credentials --access-token)" \
  -H "anthropic-version: 2026-10-21" \
  -d '{
    "model": "claude-opus-5-6",
    "max_tokens": 1024,
    "messages": [
      {"role": "user", "content": "Extract the contact: John Smith (john@example.com) wants a demo."}
    ],
    "output_config": {
      "format": {
        "type": "json_schema",
        "schema": {
          "type": "object",
          "properties": {
            "name": {"type": "string"},
            "email": {"type": "string"}
          },
          "required": ["name", "email"],
          "additionalProperties": false
        }
      }
    }
  }'
```

4. Read the result from the text content block of the response, where the JSON with `name` and `email` appears.

Writing the schema by hand is one option. You can also describe the structure as a type in your language and use an SDK helper, which fills in `output_config.format` for you and parses the response into that type.